**Q: I'm designing my customer table for Claude Linked billing. What comes back when I swap the code, and will it tell me which org the customer picked?**

It won't. The code exchange response in Linked billing (beta, Claude Platform OAuth) doesn't identify the Claude organization that the customer linked.

You get up to three values. `connection_id` identifies the connection between their organization and your user profile. Save it on the customer's record, since it lets your back end end the connection later. `access_token` is the customer's own token. `refresh_token` obtains new access tokens and appears only if your authorization request asked for `offline_access`, using the scope `billing:attribution offline_access`, which needs **Offline access** turned on for your app. Keep both tokens as secrets.